**Q: Once my Zoom WebSocket connects and events flow, I figure the connection code is finished. Right?**

Not according to the WebSockets preflight runbook in the Zoom plugin for Claude, a partner-built plugin in anthropics/knowledge-work-plugins. It treats runtime reliability as a check of its own, after the connection URL and auth, and recommends three things.

First, implement reconnect with backoff, so the client waits between reconnection attempts. Second, handle heartbeat/ping-pong messages, the keep-alive exchange on the socket, along with connection lifecycle events. Third, if multiple workers run, prevent duplicate consumers, meaning more than one worker reading the same stream.

The runbook also suggests testing this directly by forcing a disconnect and confirming that the reconnect path works.